Short jingles finish almost instantly at an audio-mastering service, while full albums take minutes, and one custom tool handles both. The engineer wants Claude to carry on during album jobs without changing how jingles behave.

Async tools on the Claude Messages API allow this choice call by call. What counts is the call's first result, meaning the `tool_result` block in the `user` message directly after the call. When that block has `status: "running"`, the call is an async call, and the application sends the outcome later. When it doesn't, the block is a final result and the call is over.

The service therefore answers album calls with `status: "running"` and gives jingle calls an ordinary result, which is simpler for work that returns in seconds. Only calls to custom tools that the request defines can be async. The wait tool must be declared in `tools`, and the model must be Claude Opus 4.8 or newer.